**Reference card: `/tunnel-client doctor`**

**Purpose.** In a Claude Enterprise MCP tunnel stack, the tunnel client is one of the components that connect out to Anthropic. Its `doctor` command shows how it makes that connection, which makes it the proof that the client goes through your HTTP forward proxy.

**Form.** `/tunnel-client doctor --config <path>`, with a path that depends on the deployment.

Docker Compose, from the deployment directory:

```bash
docker compose exec tunnel-client /tunnel-client doctor --config /etc/tunnel-client/config.yaml
```

Helm, once per gateway pod after the rollout ends and no old pod remains, for an install named `mcp-tunnel`:

```bash
kubectl -n mcp-tunnel exec <pod> -c tunnel-client -- \
  /tunnel-client doctor --config /etc/tunnel-client/config/tunnel-client-config.yaml
```

**Lines that matter.** The output covers two `relay.anthropic.com` hostnames.

| Line | What to look for |
| --- | --- |
| `path` | It names the forward proxy. A leading `SKIP` is normal, since the connection is tested by the `auth` check. |
| `auth` | It starts with `OK`. |

**Pass condition.** Both hostnames meet both rows. A good result for one hostname alone is not a pass. When the check falls short, stop, correct the cause, and repeat the command.

**When `auth` starts with `FAIL`.** Change nothing yet and run `doctor` a second time, because a deployment on Anthropic's side can produce a short-lived failure. If the second run also fails, review the forward proxy's address and its settings, and find the message in the list of tunnel client errors.